# Comparing two QuickBooks sales reports: by customer and by product

The QuickBooks report traps file in Anthropic's Small Business plugin describes separate faults in the two QuickBooks sales summaries.

| | Sales by customer (Trap 3) | Sales by product (Trap 4) |
|---|---|---|
| Fault | Parents are double-counted | Requested dates are discarded |
| Effect | Concentration overstated | Growth computes to zero |
| Fix | Drop total rows | Label with `period`; use date-aware data |

**Sales by customer.** Any customer with sub-customers gets two rows: a parent summary row and a separate total row with the same figure. Both land in the report's own top-customer list. A naive reading ranks that customer twice and overstates every concentration figure, which matters most when concentration is reported to a board. The file tells skills to drop rows whose metadata type marks them as a total before ranking, summing or computing concentration, keeping the parent summary row. Sales-by-product escapes this fault because it has no parent/child structure.

**Sales by product.** The tool `qbo_accounting_get_sales_by_product_summary` accepts `startDate` and `endDate`, then ignores them and always returns year-to-date, with `"period": "This Year"` in the payload. Requests for 2026-04-01 → 2026-06-30 and for 2026-01-01 → 2026-01-31 both returned USD 36,587.65 and 22 units. Comparing this quarter with last quarter thus yields one number twice, every product's growth rate is exactly zero, and a "top and bottom performers this quarter" section is silently a year-to-date list.

Skills must never present that report as covering a period or derive period-over-period product growth from it; they label its figures with the payload's `period`. For a window such as a quarterly review, reorder cycle or price check, they use data that honours dates, such as the invoice list or Shopify's sales dataset for the online slice, and say which was used.